**Q: An SDK call gave me error 8. That means I skipped initialization, doesn't it?**

That one is 7. Among the global `SDKERR_*` codes of the Zoom Meeting SDK for Windows, `SDKERR_UNINITIALIZE` (7) means that the SDK was not initialized before use, while `SDKERR_UNAUTHENTICATION` (8) means that it was not authorized before use.

The partner-built Zoom plugin for Claude, whose Windows guide is written for v6.7.2.26830, lists other general failures in the same table. `SDKERR_NO_PERMISSION` (12) means no permission, and `SDKERR_UNKNOWN` (13) is an unknown error. `SDKERR_OTHER_SDK_INSTANCE_RUNNING` (14) reports that another SDK instance is in progress. `SDKERR_INTERNAL_ERROR` (15) is an SDK internal error, and `SDKERR_TOO_FREQUENT_CALL` (18) appears when API calls are too frequent.